Every few seconds, a planetarium's PHP admin tool re-fetches an agent's whole history to see how a show script is coming along. The developer would rather receive each step as it happens.

Claude Managed Agents offers a live server-sent event (SSE) stream for each session, a connection that stays open and delivers events as they occur. In the PHP SDK it is opened with `$client->beta->sessions->events->streamStream()`, whose first argument is the session ID. The call also needs a streaming transporter, meaning an HTTP client that hands data over without buffering it, supplied through `requestOptions`.

```php
$streamingClient = new GuzzleHttp\Client(['stream' => true]);

$stream = $client->beta->sessions->events->streamStream(
    $session->id,
    requestOptions: ['transporter' => $streamingClient],
);
```

Leaving out the `transporter` option makes the call fall back to PHP's default buffered client, and it never returns. Guzzle is installed alongside the SDK with `composer require "anthropic-ai/sdk" "guzzlehttp/guzzle"`.